**Finding interactive pages after a move to Claude Enterprise**

The `~/Claude/` folder on the user's computer is the default place to look for interactive pages made while Claude Desktop ran on a cloud provider. After the migration to Claude Enterprise those pages won't show up on the **Artifacts** page, because the migration doesn't include them and simply leaves their files on the computer. These interactive pages are called live artifacts.